# Design note: choosing the Console organization for your plan's API credits

## Context

Claude's Max, Ultra, and Team plans provide monthly credits for the Claude Platform. The credits are delivered each month to a Claude Console organization that is linked to the plan. Someone without an organization can set one up during the claim flow or at platform.claude.com.

## Constraints

**The link is one to one.** A plan links to a single Console organization, and an organization accepts credits from a single plan. Two Max subscribers therefore can't direct their credits into the same organization.

**The link is not self-service to change.** Moving it to a different organization requires contacting support.

**The balance is shared.** Anyone with an API key in the linked organization spends from it.

**Monthly credits go first.** For covered usage, they are spent ahead of any credits that the organization has bought.

## Recommendation

Link the organization where the building will happen. The credits apply to any available Claude model on the Claude Platform, including use through the Messages API, the Message Batches API, the Console's Playground, Claude Managed Agents, and the Claude Agent SDK. If your Agent SDK project uses API keys from one organization, that organization is the natural candidate. Before linking, look at who else holds keys there, because their usage draws on the same credits.

## After the credits are spent

An organization with purchased credits or auto-reload keeps running and draws from those funds. An organization invoiced through Anthropic sales is billed as usual for whatever exceeds the credits. With no other credits available, API requests stop until the next monthly credits arrive.